# Four mistaken beliefs about prompt caching on the Claude API

Prompt caching lets a request read a stored prompt prefix instead of paying the full input price. Entries are written for 5 minutes or for 1 hour.

**"Resending the conversation at 1 hour upgrades the existing entries."** It does not. On October 21, 2026, Anthropic tested Claude Fable 5.1, Claude Opus 5.5, Claude Sonnet 5.5 and Claude Haiku 5.5 on the Messages API. A 1-hour request that added nothing to a conversation cached at 5 minutes read those entries (31 of 31) and left their lifetime short: repeated 8 minutes later, it read nothing (12 of 12).

**"The duration affects only the bill."** Speed is involved too. On Claude Sonnet 5 and Claude Opus 5, the turn after a pause kept its warm-cache latency on the 1-hour setting.

**"Claude Sonnet 5.5 saves more because it caches better than Claude Sonnet 5."** The gain comes from price. Re-priced 40-request triage sessions with the 5-minute cache and no pauses cost $0.51 USD against $3.70 USD uncached at October 12, 2026 list prices, a saving of 86% or a factor of 7.3. At Claude Sonnet 5.5's launch cache-read price of $0.20 USD per million tokens, the same tokens save 82%, next to the 83% measured on Claude Sonnet 5.

**"A three-run average settles a small difference."** Consider keep-alive requests, which refresh the 5-minute cache during pauses. With no pauses none are sent, so a keep-alive session matches a plain 5-minute session. On Claude Sonnet 5.5 the two still differed by as much as 23% within one run, which means a gap of a few percent is not a clear effect.